**Calls that allow rules never approve**

Allow rules in the Claude Agent SDK cannot approve these calls:

- `AskUserQuestion`
- MCP tools marked `_meta["anthropic/requiresUserInteraction"]`
- connector tools the organization set to `ask`
- custom tools marked `always_ask`
- `RemoteTrigger` calls that create, change, or run a cloud scheduled task
- recognized `rm` and `rmdir` critical-path removals
- a file-reading tool's reads from a network path

Such calls can still reach the `canUseTool` approval callback even though the tool is allowed. In `dontAsk` mode, Claude Code denies most of them without calling the callback.